The `cold-start-interview` skill, part of the litigation-legal plugin in Anthropic's anthropics/claude-for-legal repository, chooses its calibration vocabulary according to the side the user represents. For plaintiff work the terms are asserting, case value, contingency and SOL cliff (SOL meaning statute of limitations). For defense work they are responding, exposure, reserves where applicable and insurance tender. When the answer is both/varies, the skill captures a default side and leaves per-matter skills free to ask again.